PostgreSQL's query planning statistics need rebuilding once a backup of self-hosted Claude Managed Agents has been restored and swapped in as the live database. Docker Compose deployments do it through the `postgres` container:

```bash
docker compose exec -T postgres sh -c 'psql -U "$POSTGRES_USER" -d "$POSTGRES_DB" -c ANALYZE'
```

Kubernetes deployments use the database and role from the server's connection string (`<database>` and `<role>`), and any warnings about system tables need no action. The statement to issue in that session is `ANALYZE;`.